**Timeline: three nights of a Claude Academy sync job**

A job at a Claude Enterprise organization (HIPAA readiness is off, since the endpoint is unavailable with it on) copies Claude Academy enrollments from the Admin API with the Python SDK. An enrollment is one member's record in one course.

**Night one.** The job lists with `order_by="updated_at"`, `order="asc"` and `limit=1000`. The enrollment whose last change is oldest comes first, so the final one read marks where the next run can pick up. The job saves the largest `updated_at` it saw, `2026-10-08T18:04:10.250000Z`. That field is `UpdatedAt` in C# and Go, `updatedAt()` in Java and `updatedAt` in PHP.

**Night two.** The saved value becomes the filter:

```python
enrollments = client.organization.academy.enrollments.list(
    updated_at_gte="2026-10-08T18:04:10.250000Z",
    order_by="updated_at",
    order="asc",
    limit=1000,
)
```

Two records return. One is Ana's newly finished course. Its `id` (`ID` in C# and Go, `id()` in Java) equals the one stored on night one, because a change never alters it, so the job updates that row. The other record is identical to a stored row. The filter is allowed to return unchanged enrollments, and matching on `id` prevents a duplicate.

**Night three.** During the day Ben left the organization and Chidi deleted his Claude Academy data. Their enrollments have dropped out of the list, but the filtered query says nothing about it, so their rows remain in the copy. Dana's email address also changed, and her enrollment might not come back. The same gap applies when a course title changes or a former member rejoins the organization.